**Letting the model size its own reasoning**

Requests within one agent differ in how much thought they deserve: renaming a variable needs little, while planning a refactor across many tool calls needs more. On Claude 4.6 and later models and on Claude Mythos Preview, the Claude API can leave that per-request judgment to Claude. The mode fits multistep tool use, complex coding and long-horizon agent loops. It is called adaptive thinking, and this setting switches it on:

```text
thinking: {type: "adaptive"}
```